# Worked example: a rolling restart that lets Claude Code turns finish

An operator runs Claude Code self-hosted runners on Kubernetes (self-hosted environments are in public beta on Team and Enterprise plans) and needs to roll out a new image. The Deployment sets `terminationGracePeriodSeconds: 90` and leaves every shutdown flag at its default.

**The problem.** `--drain-wait-sec` sets how long a runner waits for running turns after `SIGTERM`, and its default is `0`. A restart therefore cuts off any turn in progress, and the session resumes on another runner without its unpushed work.

**Step 1: choose the wait.** The wait comes first because the stop timeout has to cover it. The turns and background tasks worth saving here take about two minutes, so the operator picks 120 seconds. If the work finishes sooner, the wait ends early.

**Step 2: compute the stop timeout.** At default settings the minimum is the wait plus 80 seconds, so 120 + 80 = 200. These lines of the Deployment change:

```yaml
      terminationGracePeriodSeconds: 200
      containers:
        - name: runner
          args:
            # existing arguments stay
            - --drain-wait-sec
            - "120"
```

Changing only the flag would be risky. With the timeout left at 90, it could expire during the wait and the host would kill the runner with work still running. Its sessions would get no `post-session` hook, and because the runner wouldn't deregister, the control plane could take a few minutes, sometimes longer, to requeue them.

**Step 3: tell members.** Turns that outlast the wait are still interrupted, so an Owner posts a status message on the environment at claude.ai/admin-settings/cloud-environments. Members see it at claude.ai/code in their sessions in that environment. The Owner sets an expiry, or removes the message once the runners are back.